**Q: Can I make a single plugin mandatory for just our support team without duplicating the whole marketplace?**

Yes. In the Enterprise Admin Console for Claude Desktop 3P, open the team's permission policy and use its **Installation by plugin** tables, which sit under **Plugin marketplaces** while **Also include the organization’s marketplaces** is selected. Enter the plugin's name as it appears in `marketplace.json`, and choose its level, such as **Required**. The other plugins keep their organization-wide level.

Before you do this, update every device to Claude Desktop 20.3155.0 or later. An earlier version adds no plugins at all from a marketplace that has such a level.